**Troubleshooting scripts based on Claude Code's status line examples**

The status line is the bar at the bottom of Claude Code that displays the output of a script fed with session JSON on stdin. These entries cover behavior you may meet when adapting the context usage and git examples.

**The script doesn't seem to be in use.** Check all three setup steps. The script must be saved to a file such as `~/.claude/statusline.sh` (a `.py` or `.js` file also works), marked executable with `chmod +x ~/.claude/statusline.sh`, and referenced by path in your Claude Code settings.

**The progress bar is empty although the percentage is above zero.** The context usage example draws 10 characters and fills the percentage × 10 / 100 of them, rounded down. At 9% that is zero filled blocks (▓) and ten empty ones (░); the first block fills at 10%. The whole-number percentage taken from `context_window.used_percentage` still follows the bar, as in the Bash output line `echo "[$MODEL] $BAR $PCT%"`.

**No branch appears, only the model and directory.** That is the git example's fallback outside a repository. It runs `git rev-parse --git-dir` first and calls `git branch --show-current` only when that check succeeds.

**The `+N` and `~N` markers are unclear or missing.** Green `+N` counts staged files from the lines of `git diff --cached --numstat`, while yellow `~N` counts modified files from the lines of `git diff --numstat`. Each marker is omitted when its count is zero.

**A long path fills the row.** Reduce `workspace.current_dir` to its last segment. Bash uses `${DIR##*/}` on a variable holding the path, Python uses `os.path.basename(data['workspace']['current_dir'])`, and Node.js uses `path.basename(data.workspace.current_dir)`.